**What kind of KMS key does the EFS template create, and who ends up able to use it?**

The Enterprise Frontier Safeguards (EFS) storage template creates a `SYMMETRIC_DEFAULT` key with `ENCRYPT_DECRYPT` usage and rotation turned on. Its key policy has two statements. One gives the account root `kms:*`. The other lets `s3.amazonaws.com` call `kms:GenerateDataKey`, limited to this account and this bucket, so that S3 Inventory can encrypt its reports.

In practice, anyone in the AWS account who can create IAM roles, or who holds wide S3 and KMS rights, can read transcripts, review files and file metadata, delete files and cut off Anthropic's access. Weigh that before you share the account.